**Q: What feeds the Operations and Quality Register dashboards in Claude for Manufacturing?**

Two contracts from `shared/contracts/`, the folder of files that define the data shapes the plugin's skills emit, supply those dashboards.

The `pulse-day-record.md` contract is emitted by `morning-plant-pulse`. It feeds the trend on the Operations dashboard and is read by the next pulse run, in chain 3 of the plugin's numbered skill chains.

The `quality-register-record.md` contract has two producers, `ncr-writeup` and `root-cause-capa`. It feeds the Quality Register dashboard, which is rebuilt on each run that writes a row, and it belongs to chains 2 and 5.